A food truck's ordering bot on the Claude API follows an instruction file covering combos and sold-out items. The developer plans a week of rewriting that file and will judge each draft by the eval score. He has never confirmed that the score responds to the file at all.

Checking that the mechanism is wired takes two runs, and it works the same for a tool, a memory store or an instruction file.

1. **Disabled:** he removes the instruction file and confirms the score drops.
2. **Enabled:** he restores it and reads the transcripts to confirm it actually engages.

If the score barely moves either way, the eval is not measuring the lever he plans to pull, and rewriting the file would not register in the results. He makes this check before the first full pass and again before round 1 of tuning.